A file that goes in through the Files API, Claude Tag, Claude in Chrome, Claude Code or Cowork may never be presented to an organization's AI security server for a verdict. The same is true of the new version of projects and of cloud sessions, even when the session is the continuation of a chat. These sit outside chats and projects, so the file check, a Claude Enterprise beta in Inference hooks, skips them or checks them only in some cases.